**Do I have to set the beta header and trim old messages myself on each turn when I use the thread helper in Anthropic's SDK?**

No, the helper takes care of both. Message threads are a beta Messages API feature that keeps a conversation on the server for a short time so that later requests carry only what's new. The SDK thread helper attaches the `message-threads-2026-08-12` beta header to every request that uses the thread. Its first turn is a create request:

```json
"thread": {"type": "create"}
```

Later turns are continue requests that point at the previous response:

```json
"thread": {"type": "continue", "previous_message_id": "<previous id>"}
```

Those continue requests hold only the new messages. The helper omits `system` and `tools` from them, since the thread retains the values from the create request.